To keep a conversation at a chosen effort after its early messages become a summary, set the level somewhere that still counts. One place is the top-level `output_config.effort` of the request, which applies in the meantime, with the model's default standing in when it is missing. The other is a later message that sets a level anew. A per-message level inside the summarized messages is not preserved by Claude API on-demand compaction (beta `compact-2026-09-04`).